After an afternoon of running a sample in which Claude drives a browser, a hobbyist who tracks local bus timetables wants one of its actions to behave differently. He is unsure which file to change and what to do afterwards.

The sample is `browser-use-demo` in Anthropic's claude-quickstarts repository, and modifying it takes two steps. First he edits `browser_use_demo/tools/browser.py` to add features or change behavior, since all browser actions are implemented as methods in that file. Then he rebuilds the Docker image, because the demo runs in a Docker container. A volume mount allows live Python code updates. The demo is built and started with Docker Compose, and a second form of the command is meant for development, with file watching that syncs changes automatically:

```bash
docker-compose up --build
docker-compose up --build --watch
```